**How `allowed_domains` is checked against the environment**

`allowed_domains` on an enabled web tool (`web_search` or `web_fetch`) is compared with the environment's `allowed_hosts` when a Claude Managed Agents session (beta header `managed-agents-2026-04-01`) uses a cloud environment with `limited` networking. One entry outside `allowed_hosts` makes session creation fail with a 400 error. A session update that adds such an entry fails the same way. Either list can be changed to resolve it: put the host into `allowed_hosts`, or delete the entry from `allowed_domains`.